**Questions and answers: what the Snowflake SQL API v2 will and will not run**

The answers draw on the endpoint reference in the snowflake-api skill of Anthropic's claude-tag-plugins repository.

*Can the SQL API transfer files to or from a stage?*
No. The `PUT` and `GET` statements, which handle stage file transfer, do not work through the SQL API, so a driver has to be used for them. A related gap affects stored procedures: some that return Arrow-format result sets fail as well.

*Can a request containing a single statement run `USE` or `ALTER SESSION`?*
It cannot. Those statements are supported only inside a multi-statement request, as are `BEGIN` / `COMMIT` / `ROLLBACK`, session-variable assignment, and temporary table or stage creation.

*How is a multi-statement request declared?*
Through the session parameter `MULTI_STATEMENT_COUNT`, which defaults to `"1"`. Set it to the statement count, or to `"0"` for any count:

```json
"parameters": { "MULTI_STATEMENT_COUNT": "0" }
```

*Must the statements be of one kind?*
DDL, DML and SELECT may share a request, and statement 2 can see a temp table that statement 1 created.

*Where do the rows come from afterward?*
The `200` or `202` response gives a parent `statementHandle` and a `statementHandles[]` array of child handles. The parent's `GET` shows per-child status without data, so each child is polled and fetched on its own.

*Why can a query fail to find a table that exists?*
Quoting is the first thing to check. Unquoted identifiers are uppercased, which makes the quoted lowercase `"my_table"` a separate object from `my_table` or `MY_TABLE`.